A community theater's booking assistant held six seats for a party of three. Logs showed that the server had been killed in the middle of a `hold_seats` call and restarted a minute later.

The assistant uses Claude Managed Agents (beta) with the Python reference custom tool loop, where the developer's `async` function `call_tool` does the work. This outcome is expected: a tool that was running when the process died runs again after the restart. Custom tools must therefore be safe to repeat. The protection belongs in the tool's own code, for example a check for existing work:

```python
async def call_tool(name, input):
    if name == "hold_seats":
        hold = await find_hold(input["booking_ref"]) or await create_hold(input)
        return f"Hold {hold} confirmed"
```

`find_hold` and `create_hold` are the theater's own functions. With them, a second run finds the first hold and reports it without reserving more seats.